**I thought Adspirer Search Ads only had tools for the ad platforms themselves, with nothing for Analytics or Tag Manager. Am I wrong?**

You are. Beyond its read and write tools for Google Ads and Bing Ads, the Claude marketplace listing for Adspirer Search Ads shows three tools named for other Google products: `google_analytics`, `google_search_console` and `google_tag_manager`. It also lists three tools named for specific tasks. These are `competitor_ads_research`, `audit_conversion_tracking` and `get_campaign_performance`. The first two match jobs in the plugin's description, which says it does competitor ads research and audits conversion tracking.